**Worked example: a `save_listing` tool for homes with no stated build year**

A property site uses Claude Opus 5.6 to read listing text and call `save_listing`, a custom tool with `strict: true`. Strict tool use holds a tool's input to its JSON schema. Many listings omit the build year, and the prompt says to use `null` in that case. The existing property definition reads:

```json
{ "year_built": { "type": "integer", "nullable": true } }
```

`nullable` isn't part of JSON Schema. With strict tool use or structured outputs, Claude Opus 5.6 returns a 400 error for most such keywords.

Simply deleting the keyword creates a second problem. The schema would demand an integer that the listing doesn't contain, and Claude Opus 5.6 can then make up a year or fail to match the schema. Retrying might not help. Since the prompt asks for `null`, the schema has to permit it:

```json
{ "year_built": { "anyOf": [{ "type": "integer" }, { "type": "null" }] } }
```

Had the prompt not mentioned `null`, making the field optional would also work.

An `anyOf` makes the parameter a union type, and the tool has many fields like this one. The limits on union-type and optional parameters don't apply on Claude Opus 5.6, and a request can carry 256 strict tools where Claude 5.5 and earlier models allow 20. Other JSON Schema limitations still hold, such as `additionalProperties: false` on every object.

Rollout needs care. Claude Opus 5.6 conversations are append-only: when a thinking block is sent back, the API checks that the system prompt, tools and messages before it are unchanged, and by default a failure returns a 400 error. A modified tool schema counts as an edit, so the team ships the new definition in new conversations.